**Old name, new file in an Inference hooks request**

Overwriting a stored file produces a request whose name refers to the existing file while the type, size, labels, and content refer to its replacement. No field flags that an overwrite is happening, so an AI security server can't tell this case from a first-time upload. The name comes in `file_name`, and the remaining details fill the rest of `file`, inside the file frame that Inference hooks sends for beta file checks in Claude Enterprise.